**Keeping existing SPIFFE IDs while adding a key endpoint**

Workloads already have identities under `spiffe://prod.example.com`, and the operator now publishes signing keys at `https://oidc-discovery.prod.example.com` so that Anthropic can federate them with the Claude API. The identities can stay as they are, because Anthropic does not require the two hostnames to be the same. One scopes the token's `sub` claim, while the other tells Anthropic where the signing keys are. In SPIRE Server's `server.conf` they are `trust_domain` and `jwt_issuer`:

```text
server {
    trust_domain = "prod.example.com"
    jwt_issuer   = "https://oidc-discovery.prod.example.com"
    # ...
}
```